Deciding whether to build a research tool comes down to two measures, breadth of use and criticality for an application. Scoring high on one is enough, while a tool that has neither probably isn't worth building. Useful checks include difficulty of implementation, what newly becomes possible, the number of labs that would adopt it, and the fraction of experiments for which it is the enabling technology. The bio-research plugin's Optimization Function Selection skill (anthropics/knowledge-work-plugins) presents this as its Technology Development framework and calls the warning its "Critical Rule".